An assistant principal is looking over tiered worksheets before an observation and wants a quick way to tell whether the lowest tier was watered down.

Rule R2, standard scope preservation, in the social studies reference of Anthropic's `k12-lesson-differentiation` skill names three common failure modes for below-level work. The first is replacing a corroboration task, where students compare two sources, with a single-source task; the reference calls that "not differentiation, just a different assignment." The second is removing the essential question from below-level work. The third is replacing argumentation with identification. Each one drops part of the original standard, which R2 requires every level to address. She can check the below-level worksheet against those three, and Claude is told to avoid all of them when it differentiates a lesson.